Adspirer Advertising Agent is a plugin listed in the Claude marketplace at claude.com/marketplace/plugins/adspirer-advertising-agent. It lets users run advertising campaigns from Claude. The connection goes through an MCP (Model Context Protocol) server that Adspirer hosts. According to the plugin's listing, the work it covers includes keyword research, launching and optimizing campaigns, tracking performance metrics and writing ad copy.